**Q: Claude Code's print mode can't stream, and it doesn't show anything from sub-tasks. True?**

Neither limit has held since early releases. Print mode is Claude Code's non-interactive mode, started with `-p`. Version 0.2.66 added streaming output to it through the `--output-format=stream-json` option:

```bash
claude -p --output-format=stream-json
```

Sub-task output came later. Since version 1.0.17, `-p` mode emits messages from sub-tasks, and the property to look for in order to identify them is `parent_tool_use_id`. Streaming therefore dates from 0.2.66 and sub-task messages from 1.0.17.